**What's left of a web search or code run in a local transcript?**

*I assumed that server tools would be all-or-nothing: fully logged or fully hidden.*

It's partial. In a Claude Compliance API transcript of a local session (run on the user's machine, Claude Enterprise), a web search leaves the query in the tool call's `input` and the answer's text in a `text` block. The search results are omitted, and so is the citation metadata on the answer. Both omissions are flagged: the tool result block and the cited `text` block each carry `truncated: true`.

The code execution tool follows the same pattern. You get the code in `input`, while its non-text output is replaced by a `[N non-text item(s) not shown]` placeholder.